**"Connect Claude" on an account settings page**

*Existing customers, already logged in to our product, will add Claude as a login. Can I reuse the plain link from our sign-in page?*

Use a form for that case, not a link. It's one of three situations that change Step 1 of Sign in with Claude (beta), the step that sends the browser to `auth.claude.com`:

- **A logged-in user is adding Claude as a login:** start the flow from a form.
- **You want the authorization URL's values kept out of the browser:** send a pushed authorization request, which adds a request from your back end.
- **You'll need a new ID token later:** ask for a refresh token.

Your settings page falls under the first one. Check the other two against your own needs before you write the handler.